**Debug messages that never appear**

Late in the evening, a student named Hana sprinkles `print()` calls through her tool to see where it stalls. Claude Code runs the tool, yet her terminal stays blank.

With the MCP Python SDK, `mcp.run()` starts the server over stdio, short for standard input and output. Claude Code launches the server as a program on the same computer and reads its answers from standard output, which is also where `print()` writes. On a stdio server only MCP messages can go there, and that output reaches Claude Code rather than Hana's terminal.

Python's `logging` module solves this. It writes each line right away to standard error, a separate output that apps can show as the server's log:

```python
import logging

logger = logging.getLogger(__name__)

# Inside a tool:
logger.info("Searching rooms")  # goes to standard error right away
print("Searching rooms")        # doesn't show up while the server runs
```